Selecting your organization under **Who can link** limits a Sign in with Claude OAuth app (beta) to members of your Claude Console organization, and it requires no review. The setting is on the app's **Settings** tab, and you save after choosing. The status becomes **Active**, although nobody outside the organization can sign in. One risk comes later: opening the app to other people can stop members from signing in until Anthropic approves it.